Wei works in a monorepo with an enormous git history. Shell commands that Claude Code ran there seemed to linger after finishing, and later in a session the diff of the edits those commands made stopped appearing altogether. He suspected a broken setting.

The feature involved is the Bash edit diff. Claude Code 2.1.333 (November 30, 2026) improved how long Bash commands wait for that diff in very large git repositories. The release also set a point of giving up: after 8 failed tries with no quick success, Claude Code stops trying there for the session. A diff that disappears partway through a session in Wei's repository matches this behavior. The stop is scoped to that repository and that session, so he has no setting to repair on that account.